Scored links between drug targets and diseases, built from publicly available datasets, can be queried from Claude. So can annotations on drugs, variants, targets, diseases/phenotypes, credible sets, molecular QTL studies and GWAS (genome wide association studies), plus their most relevant relationships. All of this is integrated in the Open Targets Platform, and Claude reaches it by way of the Open Targets connector.